# Quiz: timing and cost of on-demand compaction

On-demand compaction is a Claude API beta (header `compact-2026-09-04`): the application sends the `compaction` parameter and Claude returns a summary block that replaces the earlier messages.

**1. Who picks the moment to compact?**
Your code does. Any completed turn can be followed by a compaction request. The common trigger compares the estimated size of the next request with a limit you set below the context window.

**2. With prompt caching on, the last `usage` shows `input_tokens` 600, `output_tokens` 900, `cache_read_input_tokens` 52,000 and `cache_creation_input_tokens` 1,500. What is the estimate?**
It is 55,000, the sum of all four. Adding only the first two gives 1,500, which is wrong because caching limits `input_tokens` to the tokens after the last cache breakpoint.

**3. Name a way to size the conversation without `usage`.**
Send the same messages to the token counting endpoint.

**4. The attempt returns no summary. Is it free, and must the conversation stop?**
Neither. The call is billed and shows up in `usage.iterations`, where usage is zero only if no summarization call could be made. The conversation can go on unsummarized and be compacted later, whichever `stop_reason` came back.

**5. An SDK tool runner has a task budget with `output_config.task_budget.remaining` set. What happens when it compacts?**
The runner forwards the task budget as is, and the compaction request gets a 400. Leave `remaining` unset.

**6. Can that runner keep a compaction edit in `context_management` as a backup?**
No. The runner omits `context_management` from the compaction request, yet it cannot compact while the field contains a compaction edit. One runner uses one kind of compaction.